**Q: I'm on the other side of this: I'm writing my own MCP client. What are my choices for showing servers' interactive UIs in it?**

You have two routes to supporting MCP Apps, the Model Context Protocol extension for interactive HTML interfaces in the chat. The first is to use a framework: the `@mcp-ui/client` package gives you React components for rendering and interacting with MCP Apps views in your host application, with usage details at mcpui.dev. The second is to build on the App Bridge module in the MCP Apps SDK, which handles sandboxed iframe rendering, message passing, tool call proxying and security policy enforcement.